**Q: How many tools does the AWS Web Search plugin give Claude, and what are they called?**

One. The Claude marketplace listing for AWS Web Search shows a single entry under "Tools":

```
amazon-web-search___WebSearch
```

Three underscores separate `amazon-web-search` from `WebSearch` in that name. The plugin itself gives Claude current information from the web through Web Search on Amazon Bedrock AgentCore, with searches running through an AgentCore Gateway in the user's own AWS account, and `amazon-web-search___WebSearch` is the only tool that its listing names.